Private, self-signed, and reserved for the tunnel: a root needs all three properties before you bring it to an MCP tunnel in Claude Enterprise. A team that picks an intermediate from its existing hierarchy has chosen the wrong kind of certificate, and so has a team that picks a publicly trusted root. What fits is a private, self-signed root dedicated to the tunnel, which is how the type and use requirements define the tunnel's certificate authority (CA).